**validate-plugins: outputs**

`validate-plugins`, the composite GitHub action in anthropics/claude-plugins-community that runs CI validation for Claude plugin marketplace repositories, exposes five outputs. `changed-entries` is a JSON array of entry names, and `changed-external` is a JSON array of `{name, source, strict}` objects. `changed-folders` holds a JSON array of folder paths. The overall verdict appears in `result`, which is either `pass` or `fail`. Finally, `report-path` gives the path to the markdown report.